**Q: Error 3704, "API Key is invalid", Zoom web Meeting SDK. Meaning?**

Despite the words "API Key" in the message, Error 3704 means that your SDK Key was rejected. The Zoom plugin's troubleshooting guide for the Zoom Meeting SDK for Web, published in Anthropic's knowledge-work-plugins repository, gives three reasons this happens: the SDK Key contains a typo, the SDK Key belongs to a different app type, or the SDK Key has not been activated. The guide's solution is to open Zoom Marketplace and verify that the key in your code matches the SDK Key shown there exactly.